Real money is spent whenever an eval is run against the Claude API or a representative sample of real requests is replayed for lack of an eval. A cost audit that wants a measured starting figure this way first tells the user what it should cost, using token estimates and live pricing, and waits for approval. Afterwards the `usage` token counts are totaled by task. In Step 0 of `/claude-api cost-optimize`, this procedure is the paid baseline run.